Disclosure of every conflict of interest by every study group member rests, in one sample protocol passage, on policies and procedures already established by study leadership together with an NIH Institute or Center (IC). A mechanism for managing all reported dualities of interest is described as still to come. The writer names the IC by replacing the placeholder `<specify NIH Institute or Center (IC)>`. The passage is customizable example text under 10.1.12 Conflict of Interest Policy in FDA-Clinical-Protocol-Template.md, part of Anthropic's anthropics/healthcare repository.